**Q: I work on nonprofit tech products. What specific privacy measures went into NDWA's Ask Aya?**

A: Privacy was the first design constraint for Ask Aya, the Claude-based support tool from the National Domestic Workers Alliance (NDWA). Laura Liibbe, NDWA's senior director of product, listed four measures in a Q&A with Anthropic. NDWA has a zero data retention policy with Anthropic. As an organization, it deletes user conversation data after seven days. It practices data minimization, meaning it does not collect information it doesn't need, such as legal status. It also built admin role limitations into the foundation of the platform. Liibbe said privacy and security of user data were the first things NDWA explored once its governance approved exploring AI.